**Reference: Tools in the Google Drive Connection for Claude**

A tool is a named action that Claude can call once a service is connected. The Google Drive listing in the Claude marketplace provides eleven of them, shown alphabetically:

```
copy_file
create_file
download_file_content
get_file_metadata
get_file_permissions
list_recent_files
read_file_content
search_files
share_file
trash_file
update_file
```

Grouping them by what their names suggest makes the set easier to remember. The grouping below is a study aid and does not come from the listing.

| Group | Tools | Count |
|---|---|---|
| Finding files | `search_files`, `list_recent_files` | 2 |
| Getting content | `read_file_content`, `download_file_content` | 2 |
| Looking up file details | `get_file_metadata`, `get_file_permissions` | 2 |
| Creating, changing or removing files | `create_file`, `copy_file`, `update_file`, `trash_file` | 4 |
| Sharing | `share_file` | 1 |

The listing sums up the connection in one line, "Search, read, and upload files instantly," and describes its purpose as letting Claude search documents, read file contents, upload new files and analyze data. Searching and reading have tools with matching names, `search_files` and `read_file_content`. None of the eleven names contains the word "upload," although the listing states that Claude can upload files straight to the user's Drive.

For reading and analysis, the formats named are Google Docs, Sheets, Slides and PDFs. For search, the listing claims that an exact file name is unnecessary, because Claude can find a specific document when the user doesn't recall precisely what it was called.